Does a service that uploads files, submits message batches, checks token counts, and sends messages need admin rights on Claude Models on Google Cloud (Anthropic managed)? It doesn't. Those actions rely on permissions for workspace resources, as does `environments.processWork`. One predefined IAM role takes everything in `roles/claude.viewer` and adds each remaining workspace-resource permission: Claude User, whose identifier is `roles/claude.user`.